Retrieving a user profile by its ID is how a vendor on the Claude API learns whether Anthropic approved an end customer's application for zero data retention (ZDR). An end customer is one of the vendor's own customers, and each one is represented by a user profile. The retrieve call returns that profile together with its approval status. The user profiles list call leaves the status out, so it can't answer the approval question.